A migration from Claude Sonnet 5, Claude Opus 5, or Claude Opus 4.1, 4.5, 4.6, 4.7 or 4.8 to Claude Opus 5.6 can start failing with status 400 and the following text:

```text
"thinking.type.disabled" is not supported for this model. Use "thinking.type.adaptive" and to minimize thinking, set "output_config.effort" to "low".
```

The cause is a leftover attempt to turn thinking off, which Claude Opus 5.6 doesn't allow. Search the Messages API calls for `thinking: {"type": "disabled"}`, since that setting triggers the error. As the message says, the `low` effort level is the way to minimize thinking on this model.